# How to work with a file from the Claude Managed Agents assistant-ui quickstart

This guide applies to `managed-agents/assistant-ui`, the spreadsheet-analyst quickstart in the GitHub repository anthropics/claude-quickstarts. It follows the quickstart's NOTICE.md, which separates third-party assistant-ui components from the quickstart's own code.

**1. Look at the path.** A file under `components/assistant-ui/`, `components/ui/`, `components/icons/` or `hooks/` is an assistant-ui copy-in component, a third-party component copied into the project. The single file `lib/utils.ts` is one too. The notice lists `app/`, `lib/`, `setup/` and `components/tool-uis/` as the quickstart's own. Two directories therefore appear on both sides: `components/ui/` is third-party while `components/tool-uis/` is not, and `lib/` is listed as quickstart code while `lib/utils.ts` is listed with assistant-ui.

**2. To refresh or add to a copy-in component, use the assistant-ui command.** The components arrived as they do in any assistant-ui app, and NOTICE.md says to regenerate or extend them with the same command instead of regarding them as the quickstart's source:

```
npx assistant-ui@latest add thread thread-list ...
```

**3. To reuse a copy-in component elsewhere, keep its notices.** The MIT license on these components lets anyone use, copy, modify, merge, publish, distribute, sublicense and sell copies at no charge. The condition is that every copy or substantial portion includes the copyright notice and the permission notice. No warranty of any kind comes with the software, which is provided "as is", and its authors or copyright holders bear no liability for any claim, damages or other liability.

**4. To reuse the quickstart's own code, read the root license.** Code in that group follows the license at the root of the anthropics/claude-quickstarts repository.